**What destroying the Claude Tag workspace resource leaves behind**

The `anthropic_beta_claude_tag_slack_workspace` resource in Anthropic's Terraform provider can be destroyed without losing the workspace. The Slack workspace stays, and so do its Claude Tag settings. This differs from the channel resource, `anthropic_beta_claude_tag_slack_channel`, whose destruction removes the channel from Claude Tag and can't be undone. Both resources use the Claude Tag API, a beta that only Claude Enterprise organizations can access.